**I remember a "Send to cloud" option on the suggested-task cards in Claude Desktop's Code tab. We're on a third-party deployment and I can't find it. Where did it go?**

It was taken out on purpose. Claude Desktop v2.31226.0 (2026-10-08) removed the "Send to cloud" option from the Code tab's suggested-task cards in third-party deployments, because those deployments cannot use it.

You did not lose a working feature: the option that you remember was one your deployment could not use even when it appeared. The removal concerned that one option on the cards, and it was listed as a change for third-party deployments.